A cloud operator at a media company runs the Claude apps gateway with Amazon Bedrock behind it. She had pointed the traffic at a different endpoint using an environment variable on the gateway's host. After an upgrade, the variable seems to have no effect.

Claude Code 2.1.321 changed how the gateway's Bedrock, Vertex and Foundry upstreams choose their endpoint. An upstream is the provider that the gateway passes requests on to. These three kinds now ignore the `ANTHROPIC_*_BASE_URL` variables in the gateway's environment, which is why her setting stopped working. To use another endpoint, she sets `base_url` on the upstream itself. The same step applies to a colleague whose gateway uses Vertex or Foundry: the address belongs in that upstream's `base_url`, since the environment variables are no longer read for this purpose.